**Q: Our repo's `.mcp.json` lists the servers straight at the top level, without an `mcpServers` key. I believe adding a project-scoped server in Claude Code will overwrite that file. Is that still so?**

Not in Claude Code 2.1.327. That release changed this command's behavior:

```bash
claude mcp add --scope project
```

When `.mcp.json` lists its servers at the top level with no `mcpServers` key, the command now stops instead of overwriting the file. Your file has exactly that shape, so on 2.1.327 the command halts and the servers you already listed are not written over. Overwriting is the behavior that the release replaced, so check your version before running the command against that file.